A member of a Claude organization who wants their own chats, plus links to artifacts they own, has to use Claude Desktop or Claude on the web, since exporting isn't available in Claude for Android or Claude for iOS. The export starts at Settings > Privacy and leaves out the contents of uploaded files. It depends on the organization having enabled the setting "Allow members to export their own data."